The `--channels` flag lets messages sent to your Telegram bot reach a Claude Code session through the Telegram channel, a research preview plugin. Once the plugin is installed and the token configured, exit Claude Code and restart it:

```bash
claude --channels plugin:telegram@claude-plugins-official
```

Next, start the plugin's MCP server with your token by reconnecting it at the Claude Code prompt:

```
/mcp reconnect plugin:telegram:telegram
```

The output `Reconnected to plugin:telegram:telegram` shows that the server has started.